A new data analyst starts on Monday at a small publishing house, and Tomás, who handles onboarding, has nothing but her email address. He would like his onboarding script to bring her into the company's Claude organization along with her other accounts.

An email address is what the Claude API uses to bring in a new person. Among the beta Organization endpoints is Create Invite, which invites a user to join the organization by email:

```
POST /v1/organizations/invites
```

Tomás adds this call to the script as one more step for each new hire. The call produces an invite, a record that he can look up afterwards: `GET /v1/organizations/invites` lists the organization's invites, and one that is still pending can be deleted with `DELETE /v1/organizations/invites/{invite_id}`.